The Elixir LS plugin for Claude Code, which integrates the ElixirLS language server, supports three file types. Files ending in `.ex` hold Elixir source, files ending in `.exs` hold Elixir scripts, and files ending in `.heex` hold Phoenix HEEx templates. The code intelligence and diagnostics that the plugin provides for Elixir projects cover these three extensions.